Amara, a team lead at an online education company, is drafting a request to the colleague who controls their AI account. She is stuck on two things: how much power to ask for over the paging system, and what dollar cap to propose.

The template message in TAG-SETUP.md, part of Anthropic's On-Call Kit, covers both. Addressed to the Claude org Owner who provisions Claude Tag (@Claude in Slack channels), it asks for read-only connections to the metrics tool, log tool, GitHub org or repo, and pager tool. For the pager it specifies "read incidents only — no paging permission yet".

The spend limit is left as an `{{amount}}` blank. If Amara has no number, the template suggests that a few hundred dollars is a common ceiling for a pilot month, adding that the pilot itself measures the real figure.